**Reference: tools exposed by the UserTesting plugin for Claude**

UserTesting's plugin in the Claude marketplace links UserTesting to an AI workflow. Its stated purpose is to let users build and launch tests and reach customer insights while remaining in their own tools, and the listing sums this up as "Real customer insight in your AI workflow."

Ten tools appear on the listing. Nine of them share the prefix `ut___`, written with three underscores:

- `ut___accounts`
- `ut___audiences`
- `ut___check_approval_status`
- `ut___create_test`
- `ut___launch_test`
- `ut___test`
- `ut___test_plan`
- `ut___test_summary`
- `ut___workspaces`

The tenth tool does not carry that prefix and is named `x_amz_bedrock_agentcore_search`.

Several names contain the word "test": `ut___create_test`, `ut___launch_test`, `ut___test`, `ut___test_plan` and `ut___test_summary`. The remaining `ut___` names refer to accounts, audiences, approval status and workspaces.

The listing describes the way of working as natural language. From the AI chat interface, a user can ask in ordinary words to have a test plan generated, to have a test configured and launched, and to have results retrieved. Those three activities (planning, launching and retrieving) are the capabilities the listing claims for the plugin, and the ten tools above are the complete set it shows.